**`order_by` and `order` on Get Chat Project Usage**

`order_by` names the sort field on the Claude API's beta Get Chat Project Usage endpoint (Claude Enterprise, `read:analytics` scope). Its only supported value is `project_id`, which is also the default; anything else returns 400. `order` takes `asc` or `desc` and defaults to `asc` for that column. Sending `order_by`, or `order` without `order_by`, returns 400 if the request also has `group_by[]` or a filter on `rbac_group_id` or `user_id`.

```
GET /v1/organizations/analytics/apps/chat/projects?order_by=project_id&order=desc
```